A tax preparer's developer has a seasonal plan. The firm pays for its Claude Team plan annually, so he expects a year of included Claude API credits up front, to be held until spring, when the client-letter generator gets heavy use.

The schedule works differently. On annual plans, the API credits included with Claude Max, Ultra, and Team arrive monthly. On other plans they arrive each billing cycle, shortly after the plan payment is processed.

Saving them up fails too. Unused credits expire at the end of each billing cycle, or monthly for annual plans, and nothing rolls over. Whatever the firm leaves unspent in the autumn is gone by spring. He can put each quiet month's credit toward building and testing the letter generator, and budget the busy season around one month's credit at a time plus any purchased credits.